To see what a tool returned before the next request leaves, ask the beta Claude SDK tool runner for the result inside your loop. Doing so actually runs the tools Claude called in that turn. That includes a turn whose output missed your schema, reported as `schema_enforcement_failed` on models later than Claude 5.5, so make the request only under a `tool_use` stop reason:

```python
for message in runner:
    if message.stop_reason == "tool_use":
        tool_response = runner.generate_tool_call_response()
```

The method is `generate_tool_call_response()` in Python and `generateToolResponse()` in TypeScript.